When Claude Desktop won't connect to a Linux, macOS or Git Bash host for a Code session, `ssh.log` on the user's own computer can show what arrived in place of the line the app expected. That line is the first one printed by setup's first command, and a startup file, a login wrapper or `ForceCommand` on the host may have dropped or altered it. A banner ahead of the line is harmless. SSH setup gained this check in v6.28899.2 on 2026-11-19.